An unfamiliar burst of Claude API calls appeared overnight at a property-maintenance startup. The tenant chatbot, the work-order sorter and the contractor emailer had all been handed the same workspace key, so the developer could not easily say which program was responsible.

Service accounts on Claude Platform address this. A workspace API key *is* a credential. An Anthropic service account (`svac_...`) instead *has* credentials: it is a named, non-human identity, and a service account key or a federated token from Workload Identity Federation acts as that identity.

The developer can create a named service account for each of the three programs and have each one authenticate as its own. Because every workload then signs in as a named service account, it is easier to audit which workloads acted as which service account.